# Annotated terminal walkthrough: from apply to agent session

This walkthrough uses the Anthropic Terraform provider (`anthropics/anthropic`) with the `managed-agents/coding-agent` example, found in the GitHub repository `anthropics/terraform-provider-anthropic`.

## Apply, with the API traffic recorded

```bash
TF_LOG_PROVIDER=DEBUG terraform apply 2> provider.log
```

The environment variable `TF_LOG_PROVIDER=DEBUG` turns on logging of every request the provider sends and every response it receives, and the redirect collects that output in `provider.log`. The provider redacts its own credentials and schema-sensitive fields in those requests and responses. Other fields and error messages can still contain a secret, so inspect the file before attaching it to a ticket or chat.

## Notice what the apply leaves out

No Managed Agents session starts during the apply, because the provider doesn't model sessions as resources. The handoff to a session happens through outputs, which are values a Terraform configuration exposes.

## Print the request body

```bash
terraform output -raw session_request
```

The example renders the complete body of a session request into its `session_request` output. Pass the printed text to the SDK's method for creating a session.

## Adapt the pattern

When writing outputs for a different configuration, use this list:

| Value | Needed by a session? |
|---|---|
| Agent's `id` | Required |
| `environment_id` | Required |
| Agent's `version` | Optional |
| `vault_ids` | Optional |
| Memory stores to mount, as `resources` | Optional |

## When the session should recur

If the goal is sessions that begin on a schedule, a scheduled deployment is the feature to use in place of this manual sequence.